**`runId` in the `Workflow` tool's output**

`runId` is an optional string on `WorkflowOutput`, the result type of the `Workflow` tool in the TypeScript Agent SDK. It identifies a workflow run, and its value is what a later `Workflow` invocation passes as `resumeFromRunId`. The field is absent when `status` is `"remote_launched"`, meaning the run was dispatched to a cloud session. For those runs the resume handle is the cloud session URL, which the output carries in `sessionUrl`.

```typescript
// Excerpt of WorkflowOutput
runId?: string;
sessionUrl?: string; // set when the workflow launched as a cloud session
```